**Transforming data in natural language with Tines**

A security or IT team that needs a sophisticated data manipulation, but has no engineer available to write code for it, can describe the manipulation in natural language instead. According to Anthropic's customer case study, this removes the reliance on engineering resources for such work. The Tines feature that offers it is called Automatic Transform Mode, and Claude Haiku is the model behind it.